**Q: Doesn't the Anthropic Java SDK force you to catch checked exceptions? That's what put me off when I tried it in early February 2025.**

That changed soon after you tried it. Version 0.3.0 of the Anthropic Java SDK, released on 2025-02-21, got rid of checked exceptions in the client. Checked exceptions are the kind that the Java compiler requires you to catch or declare. The same release brought other client improvements. It added an `onCompleteFuture()` method to `AsyncStreamResponse`, written as `AsyncStreamResponse#onCompleteFuture()`. It also supported `JsonField#asX()` for known values and updated the enum `asX` methods. In early February 2025 you would have been using 0.1.0 or 0.2.0, both older than these changes.